**I run `claude plugin marketplace update` every morning to keep my Claude Code plugins fresh. That upgrades everything, right?**

No, it doesn't upgrade your plugins. Run in the shell without a marketplace name, that command refreshes the listing of every marketplace, while the plugins you've installed remain at the versions they already had.

```bash
claude plugin marketplace update
```

To actually move plugins to new versions, use something else. `claude plugin update <plugin>@<marketplace>` updates a single plugin from the shell. Inside a session, **Update marketplace** on the **Marketplaces** tab of `/plugin` updates the plugins from one marketplace together and reports any it left for you. Claude Code offers no command that updates all plugins at once.